**Reading the MCP Registry server list page by page**

Walking through the server list of the MCP Registry, currently in preview, starts with a request to `GET /v0.1/servers` that sets `limit`, such as `?limit=100`. The reply has this shape:

```jsonc
{
  "servers": [
    /* ... */
  ],
  "metadata": {
    "count": 100,
    "nextCursor": "com.example/my-server:1.0.0",
  },
}
```

To continue, a client copies the value of `nextCursor` into a query parameter named `cursor`, giving `?limit=100&cursor=com.example/my-server:1.0.0`. This mechanism is the endpoint's cursor-based pagination.